A meal-planning app handles exactly one tool call per conversation. It fails when Claude checks the pantry, sees the result, and then asks for a recipe lookup too.

Tools that run in the application need the canonical client tool loop of the Claude API, a `while` loop keyed on `stop_reason`, the value that says why the response ended:

1. Send a request with the `tools` array and the user message.
2. Claude responds with `stop_reason: "tool_use"` and one or more `tool_use` blocks.
3. Run each tool and format the outputs as `tool_result` blocks.
4. Send a new request with the original messages, the assistant's response, and a user message containing the `tool_result` blocks.
5. Repeat from step 2 while `stop_reason == "tool_use"`.

With this loop in place, the recipe lookup is handled as another pass.